**Want Haiku handling Claude Code's background stuff on Bedrock. Which setting?**

Use the `ANTHROPIC_DEFAULT_HAIKU_MODEL` environment variable, and give it a model ID that is available in your Amazon Bedrock account:

```bash
export ANTHROPIC_DEFAULT_HAIKU_MODEL='us.anthropic.claude-haiku-4-5-20251001-v1:0'
```

You have to opt in because Haiku may not be enabled in every account or region. For that reason, Claude Code on the Bedrock Invoke API gives background tasks, such as session title generation, to the default Sonnet model, and a session that uses only Mantle gives them to the primary model. The example ID has the `us.` cross-region inference profile prefix, which you should adjust if you use a different region prefix.